More than 72,000 alumni make up the network of the organization that partnered with Anthropic on the Claude Academy course AI Fluency for K-12 Educators. Its work is aimed at giving every child the foundation to learn, lead, and thrive. This partner is Teach For America, a leadership development organization.